A recipe-planning service runs on Claude Sonnet 5. Its developer saw a colleague's code that adds an app instruction partway through the message list, and wants to copy it for a "vegetarian week" toggle:

```json
{"role": "system", "content": "Suggest vegetarian dinners only."}
```

That entry is a mid-conversation system message, a `role: "system"` item inside `messages[]` in the Claude API. It is not available on Claude Sonnet 5, even though the similarly named Claude Sonnet 5.5 and Claude Sonnet 5.6 support it. On Claude Sonnet 5, the instruction goes in the top-level `system` parameter instead:

```json
"system": [{"type": "text", "text": "You plan weekly meals. Suggest vegetarian dinners only."}]
```

If the service uses prompt caching, there is a cost to plan for. Top-level `system` renders ahead of `messages`, so editing it mid-chat means the cached turns are processed again uncached.